Optional properties with a single possible value stay enums after the upgrade to Claude API C# SDK v13 (API version `2026-10-21`), as `BetaManagedAgentsGlobToolConfigParams.Type` does. Two v12 enum names must be updated all the same. Replace `BetaPackagesType` with the `Type` enum in the beta `Environments` namespace, and replace `BetaManagedAgentsBashToolConfigParamsType` with the `Type` enum in the beta `Agents` namespace.

```csharp
Anthropic.Models.Beta.Environments.Type
Anthropic.Models.Beta.Agents.Type
```